Standard speed is what Claude Code falls back to when Google Cloud's Agent Platform refuses fast mode, a behavior of the provider called Google Cloud (Google managed). Fast mode there covers two models, Fable 5.2 and Opus 5.6, and three locations: the global region, the US multi-region, and the EU multi-region. Searching the web on this provider also depends on the model, and is available for Haiku 4.5, Sonnet 4, Opus 4, and later models.